# How to Define a `tool_search` Meta-Tool for Claude

A meta-tool is a tool whose job is to find other tools. These steps follow the client-side pattern in the Claude Cookbook recipe "Tool search with embeddings" (November 24, 2025), which uses Python, the `anthropic` SDK and the model `claude-sonnet-5-5`.

**1. Write the definition.** `tool_search` is an ordinary custom tool with a name, a description and an `input_schema`:

```python
TOOL_SEARCH_DEFINITION = {
    "name": "tool_search",
    "description": "Search for available tools that can help with a task. Returns tool definitions for matching tools. Use this when you need a tool but don't have it available yet.",
    "input_schema": {
        "type": "object",
        "properties": {
            "query": {
                "type": "string",
                "description": "Natural language description of what kind of tool you need (e.g., 'weather information', 'currency conversion', 'stock prices')",
            },
            "top_k": {
                "type": "number",
                "description": "Number of tools to return (default: 5)",
            },
        },
        "required": ["query"],
    },
}
```

**2. Check the two inputs.** Only `query` is required, and it is a string describing in everyday language the kind of tool wanted. `top_k` is an optional number that sets how many tools come back, with 5 as the default.

**3. Keep the last sentence of the description.** It tells Claude when to make the call: whenever it needs a tool that is not available to it yet.

**4. Provide this tool alone at the start.** The recipe gives Claude `tool_search` and nothing else initially. The weather and finance tools in its library are all reached through a search.

Once this is in place, discovery happens on demand. In the recipe's design, when `claude-sonnet-5-5` lacks a capability it calls `tool_search`, receives the matching tools in the result, and can use them immediately.